On his third day at a software company, a new support agent has a billing problem to log in RT (Request Tracker). He does not yet know which queues exist, what fields a given queue has, or how to find the account of the colleague who handles refunds.

His team has connected Claude to its live RT instance with the RT (Request Tracker) plugin from the Claude marketplace, an MCP server that works via the REST2 API. The plugin supports looking up queues and users, and five of its tools serve that purpose. Three concern queues: `get_queue`, `list_queues` and `get_queue_fields`. Two concern users: `lookup_user` and `get_current_user`.

Going by the names, `list_queues` fits his question about which queues exist, `get_queue_fields` fits the one about fields, and `lookup_user` fits finding his colleague.